**Design note: which side opens the connection for Inference hooks and the Compliance API**

An engineer who supports a Claude Enterprise organization may be asked to integrate Inference hooks, the Compliance API, or both. The two features share an audience of security, legal, and compliance teams. They part ways on timing, on function, and on who initiates the call, and that last difference decides what gets built.

*Inference hooks: you build the receiver.* Anthropic is the caller. It sends an HTTPS `POST` to your AI security server, an HTTPS service that your organization or its security vendor operates, and waits for an allow or deny verdict. The verdict timeout is configurable and defaults to 5 seconds. Once your organization generates its signing secret, requests are signed according to the Standard Webhooks specification.

*Compliance API: you build the client.* Your code is the caller, and Anthropic's API answers. It retrieves activity, chats, files, projects, session transcripts, and users for audit and export.

| Question | Inference hooks | Compliance API |
| --- | --- | --- |
| Who calls? | Anthropic | You |
| Who answers? | Your AI security server | Anthropic's API |

*Work beyond the server.* Writing the receiver doesn't finish an Inference hooks project. Configuration covers allowing the feature for the organization, setting up and testing the AI security server, selecting what to check and how failures are handled, and enforcing verdicts. It requires the `organization:manage` permission in claude.ai, which only the Owner and Primary owner roles hold.

*Scope.* Inference hooks are limited to Claude Enterprise organizations. They aren't available on Amazon Bedrock or Google Cloud, and Claude Platform organizations (API access through the Platform) are out of scope.